**`filesystem.disabled: true` in inline settings is being ignored. TypeScript Agent SDK 0.3.346. Why?**

Check whether your `sandbox` option lists any `credentials.files`. Version 0.3.346 of the Claude Agent SDK for TypeScript changed the `sandbox` option so that `filesystem.disabled: true` in inline `settings` no longer applies if the option lists any `credentials.files`. One listed file is enough to trigger this.

To get the effect back, set `filesystem.disabled: true` in the `sandbox` option itself instead of in inline `settings`. The change concerns only that combination: the value placed in inline `settings` while the `sandbox` option has entries under `credentials.files`.